Repairing a harness so that it only adds to a Claude conversation and never rewrites it can still disturb sessions that are mid-flight. If the repaired code sends a different `system` or `tools` than a session last received, that session has been changed, and its preserved thinking (earlier thinking blocks replayed on later turns) is affected. Making the harness append-only therefore calls for a staged release: apply the new versions to new conversations only. Running sessions still receive safety changes and required deletions of secrets, injected text or personal data.